**`~/.claude/keybindings.json` in Claude Code**

`~/.claude/keybindings.json` rebinds keyboard shortcuts in Claude Code's interactive CLI. Claude Code reads it at session start and hot-reloads it when you edit the file. Run `/keybindings` in a session to create the file or open it. Some shortcuts are reserved, so check the reserved shortcuts before you pick a key.